**Scenario: a device trial with no interim looks**

A team uses the clinical-trial-protocol skill from Anthropic's life-sciences repository to draft the statistical plan for a two-arm randomized medical device study. The team has decided against interim analyses. Three parts of Section 9.4 take shape from those choices.

Because the intervention is a device, the safety analyses in 9.4.4 gain a block on device-related complications. The draft commits to reporting how often the device malfunctions and in what way, any device-related infections, and cases where the device needs removal or revision. It compares these figures with predicate device rates only if such rates are available.

Table 1 in 9.4.5, Baseline Characteristics by Treatment Arm, is meant to show that the groups start out comparable. It draws on the intent-to-treat (ITT) population of all randomized participants and has columns for Intervention Arm, Control Arm and Total. Its rows span demographics, disease characteristics, prior treatments, baseline efficacy measures and baseline laboratory values. A continuous variable appears as mean ± SD (standard deviation) and median (range), while a categorical variable such as sex appears as n (%).

For 9.4.6, the draft takes the branch for trials without interim analyses. It declares that no formal efficacy or futility analyses will occur and that the study proceeds to full enrollment unless safety concerns emerge. Investigators watch safety continuously. A Data and Safety Monitoring Board (DSMB) or safety monitoring committee (SMC) reviews aggregate data, and the DSMB, working under a charter, can recommend that the trial be terminated.